Two services at a podcast-hosting company call Claude from C# to draft show notes. One holds an ordinary key, the other receives an access token at runtime, and the developer wiring them up isn't sure whether both values go in the same place.

They go in different properties. In the Anthropic C# SDK, a credential passed by hand to `AnthropicClient` is either an access token or a Developer API key. An access token, such as one issued by Workload Identity Federation, belongs in `AuthToken`. A Developer API key belongs in `ApiKey`.

```csharp
using Anthropic;

// Service holding a Developer API key
AnthropicClient keyClient = new() { ApiKey = "my-anthropic-api-key" };

// Service holding an access token
AnthropicClient tokenClient = new() { AuthToken = accessToken };
```

In this example `accessToken` is the string the second service obtained. The matching environment variables are `ANTHROPIC_API_KEY` and `ANTHROPIC_AUTH_TOKEN`.